Mirela runs the agents that file tickets for a logistics company. One morning an agent's login to an outside tool is gone, and she wants to know whether somebody removed it for good. On Claude Platform, such logins are credentials kept in vaults, which are workspace-scoped containers for the credentials agents use to reach external tools.

The Claude Compliance API activity feed can answer her question. She filters it for the activity that records a permanent credential deletion on the API platform:

```
GET /v1/compliance/activities?activity_types[]=platform_vault_credential_deleted
```

Each `platform_vault_credential_deleted` entry carries `credential_id`, the deleted credential (for example "vcrd_01HX..."), and `vault_id`, the vault it belonged to (for example "vlt_01HX..."). An optional `workspace_id` may also appear. Mirela compares `credential_id` with the ID of her agent's credential to see whether that one was deleted.